Her iPad's Home Screen has become crowded, so Yusra, a pastry chef, wants to clear off the holiday baking countdown Claude made for her. She'd like to keep it for next year.

Removing is the action that fits. For a custom widget made with Claude for iOS (in beta on Pro, Max, and Ultra), she does this:

1. Touch and hold the widget.
2. Tap "Remove Widget."
3. Tap "Remove."

This takes the widget off the Home Screen without deleting it. It also may not stop a scheduled task that supplies the widget's content, and each run of such a task counts toward her usage limits. If the countdown has one, Yusra can ask Claude to stop it or delete the task under Scheduled.